**Q: After reconnecting to a Managed Agents session, my C# client sometimes waits forever on the new stream. Why does it never exit?**

Most likely the turn finished while you were disconnected. A Claude Managed Agents (beta) stream carries only later events, so a session that is already done sends nothing that would end your loop. Check before reading the new stream, using `(await client.Beta.Sessions.Retrieve(session.ID)).Status` and the history from `client.Beta.Sessions.Events.List`. Stop in either of these cases:

- The session is `terminated`.
- Its newest status event is an idle whose stop reason is something other than `requires_action`, and no `user.message` or `user.define_outcome` event follows it.

An idle with `requires_action` does not qualify, and neither does an idle followed by one of those two user events. In those situations, continue with the reconnect.